Someone who wants to ask plain-language questions about their own care, with records from both the doctor's office and the health insurer available together, can find a connector for that purpose in the Claude marketplace. It collects those health records in a single place so that the questions can be asked there. The connector is called Flexpa, after the company behind it, which describes itself as a health data interoperability company.